**Leak rules and token revocation for the grant signing key**

The leak rules in the agent identity issuer setup are the first thing to apply when the signing key for workload authorization grants (beta, self-hosted Claude Managed Agents) leaks. The server uses this key to sign grants, the JWTs it trades for agents' OAuth tokens. Follow every rule right away, and count authorization servers among the receivers that the rules mention. The second action is having each authorization server revoke your agents' tokens. Those tokens may still be accepted until they expire.